Kwame adds a "Go now" button to the newsroom dashboard he maintains in Rust, so that an editor can kick off a rolled-out agent on demand. He copies the handler from his pause button, changes the method name, and the compiler rejects the variable's type.

The method is right and the type annotation is wrong. In the Anthropic Rust SDK, a Managed Agents deployment is run with the beta call `client.beta().deployments().run(DeploymentRunParams)`, which sends `POST /v1/deployments/{deployment_id}/run`.

```rust
// params: DeploymentRunParams
client.beta().deployments().run(params).await
```

Awaiting it returns a `BetaManagedAgentsDeploymentRun`, the object for the run, whereas `pause`, `unpause` and `archive` on the same accessor return the deployment itself as `BetaManagedAgentsDeployment`. Kwame's new handler has to accept `BetaManagedAgentsDeploymentRun` instead of the type he copied over.